**Streaming events and a parsed object from one request**

An application that wants to handle events while a response streams, and still end up with an instance of its own class such as `Order`, can do both in version 1 of the Anthropic Python SDK. `messages.parse()` is not the tool for it, since its `stream` argument no longer exists. Open the streaming helper `client.messages.stream()` in a `with` block, iterate it, then call `get_final_message()` and read `.parsed_output`:

```python
with client.messages.stream(..., output_format=Order) as stream:
    for event in stream:
        ...
    order = stream.get_final_message().parsed_output
```